**Why `Encounter.class` should not be wrapped**

Wrapping the value of `Encounter.class` in a `coding` array is a common FHIR R4 error. That field takes the bare Coding type, as in `{"system": "http://terminology.hl7.org/CodeSystem/v3-ActCode", "code": "AMB"}`. The wrapped form, called a CodeableConcept, belongs on `Observation.code` and `Condition.code`; a systolic blood pressure example is `{"coding": [{"system": "http://loinc.org", "code": "8480-6"}], "text": "Systolic BP"}`. This distinction and the warning about the mistake come from the fhir-developer skill, included in Anthropic's Claude for Healthcare plugin.